**Q: I'm setting up a script to see who requested a connector in our Claude Enterprise org. What kind of key do I need to ask our admin for?**

The List Connector Request Requesters endpoint (`GET /v1/organizations/connector_requests/{directory_connector_id}/requesters`, in the beta Connectors API) takes two kinds of credential:

- An Admin API key that carries either the `read:connectors` scope or the `read:org_audit` scope. One of the two is enough.
- A Compliance Access Key that carries the `read:compliance_org_data` scope.

The second option has a condition: `read:compliance_org_data` is accepted only while the Compliance API is enabled, so a script that depends on that scope works only during that time. Whichever key you get, send `anthropic-beta: ce-connectors-2026-09-16` with every request, or the call returns `404`.